Two Composer packages go into a PHP project that needs Anthropic's own library for the Claude API. One is `guzzlehttp/guzzle`. The other is the SDK itself, which Anthropic publishes as its official PHP SDK under the name `anthropic-ai/sdk`. Both names are passed to the same `composer require` call:

```bash
composer require "anthropic-ai/sdk" "guzzlehttp/guzzle"
```